Reviewing campaign performance, budget pacing, account health, organic rankings or conversion tracking against live authorized data is possible in Claude through HireOtto's hosted MCP connectors. Those connectors carry the data for a Claude marketplace plugin made by HireOtto, which is called HireOtto Marketing Skills.